SDK and headless (`-p`) sessions of Claude Code start up differently from version 2.1.277: the first turn no longer waits on the per-directory CLAUDE.md lookup. That version also removed a background request. `claude -p` runs launched outside an SDK or IDE no longer make the auto-title request that went to the Haiku model.